**The no-preamble system prompt instruction**

A no-preamble instruction in the system prompt replaces prefills such as `Here is the requested summary:\n`, partial assistant messages that were used to skip introductory text. Claude 4.6 and later models and Claude Mythos Preview do not support prefill on the last assistant turn, so use this wording:

```text
Respond directly without preamble. Do not start with phrases like 'Here is...', 'Based on...', etc.
```

Other options are asking for output within XML tags, using structured outputs, or using tool calling. Post-processing can strip the occasional preamble that still appears.